Recording what happens in the field is one use of Claude with the AGRI farm-management platform. Daily crew work can be confirmed, harvest tags and irrigation records can be registered, and both labor and machinery tasks can be reviewed or created on request. Claude handles each of these inside AGRI through a Claude marketplace connector called agri-mcp.tcit.cl, which needs an AGRI account.